# Keep, rewrite, add or delete: sorting dependency lines for the `anthropic` Python SDK 1.x

An async worker uses `DefaultAioHttpClient()`, the SDK's aiohttp-backed client, and validates its payloads with Pydantic v1. It already runs on Python 3.10, the minimum for 1.x. Its dependency file uses compatible-release pins. Each relevant line gets one of four verdicts.

**Rewrite: `anthropic`.** The 0.x requirement must change for 1.x to be installed. Since the file uses `~=`, the specifier becomes `~=1.0`. A file built on ranges would say `anthropic>=1,<2`, Poetry would say `^1.0`, and a project with exact pins would write `anthropic==<latest 1.x>`.

**Delete: `httpx-aiohttp`.** In this worker the package was pinned purely to make `DefaultAioHttpClient()` function. The aiohttp transport is part of the SDK in 1.x, and the `aiohttp` extra now pulls in only `aiohttp`.

**Add: `httpx2>=2.0`.** The worker builds a `Limits` object for its client and now imports it from `httpx2`, the maintained `httpx` fork that 1.x is built on. Reusing the `>=0.27` from the worker's old `httpx` line would be a mistake, because `httpx2` has a version line of its own that starts at 2.0. Matching the version that `anthropic` resolved is the alternative; `pip index versions httpx2` shows what is available.

**Keep: Pydantic v1.** SDK 1.x supports both Pydantic v1 and v2, so no model rewrite is forced.

The resulting SDK-related lines:

```text
anthropic[aiohttp]~=1.0
httpx2>=2.0
```

Beyond the Python floor, the `anthropic`, `httpx-aiohttp`, `httpx2` and `httpx` entries and a regenerated lockfile, the upgrade asks nothing else of the environment.